**Q: Something is slowing Claude Code down and I suspect one of my hooks. A field in my custom agent file also doesn't seem to do anything. How do I debug either?**

Start Claude Code with the debug flag:

```bash
claude --debug
```

Version 2.1.296 (October 9, 2026) improved this output for both problems. Command hooks on tool calls, prompts, SessionStart and Stop began logging their command, plugin, outcome and duration when they finish, so comparing durations identifies a slow hook. For custom agent files, `--debug` started naming any frontmatter fields that Claude Code doesn't recognize, with a hint when the cause is probably a typo.